"Who changed what Claude says in the support channel, and who approved it?" An engineering lead at a concert-ticketing company has no answer, because a teammate adjusts Claude's Slack behavior with a one-off script that nobody reviews. The company's servers, by contrast, change only through approved Terraform configuration files.

Anthropic's Terraform provider closes that gap. Its `anthropic_beta_claude_tag_*` resources call the Claude Tag API on the team's behalf, so a change to how Claude behaves in Slack travels through the same review as an infrastructure change. A channel is declared with `anthropic_beta_claude_tag_slack_channel` and a workspace with `anthropic_beta_claude_tag_slack_workspace`.

Two conditions apply. The Claude Tag API is in beta, under the beta header `experimental-claude-tag-2026-10-21`, and only Claude Enterprise organizations can use it.